An agent that writes and runs tests can keep the whole toolset while going without the web. In Claude Managed Agents (beta), the way to say "everything except these" is to leave tools enabled by default and switch off the two web tools, `web_fetch` and `web_search`, by name. That is the deny-list form of `agent_toolset_20260401`, shown here with the Python SDK:

```python
test_writer = client.beta.agents.create(
    name="Test writer",
    description="Writes and runs tests.",
    model="claude-sonnet-5-6",
    system="Write focused tests for the behavior you are given and run them.",
    tools=[{"type": "agent_toolset_20260401", "default_config": {"enabled": True, "permission_policy": {"type": "auto"}},
            "configs": [{"name": n, "enabled": False} for n in ("web_fetch", "web_search")]}],
)
```